Beyond watching a customer's browser live, a support agent in a Zoom co-browsing session can also scroll the page that the customer is sharing, provided the customer gives consent. The zoom-cobrowse-sdk reference skill, part of the partner-built Zoom plugin for Claude, records this consent-dependent scrolling as a capability of the Zoom Cobrowse SDK and names it Remote Assist.